**I'm writing a parser for the Claude Code managed settings configuration response. What fields come back?**

`GET /v1/organizations/claude_code/managed_settings/configuration`, part of the beta Claude Code Managed Settings API for Claude Enterprise organizations, returns a `BetaClaudeCodeManagedSettingsConfiguration` object with five fields: `type`, `mode`, `mode_updated_at`, `rbac_group_order` and `rbac_group_order_version`. The `type` value never varies; it is always `claude_code_managed_settings_configuration`. A 200 response looks like this:

```json
{
  "mode": {
    "type": "organization"
  },
  "mode_updated_at": "2019-12-27T18:11:19.117Z",
  "rbac_group_order": [
    "rbac_group_012rppKaSVsmTo6NqRDXQXNF"
  ],
  "rbac_group_order_version": "rbac_group_order_version",
  "type": "claude_code_managed_settings_configuration"
}
```

Allow for `mode_updated_at` being `null`, which happens when the mode has never changed.